A small web agency runs a PHP storefront and a Ruby order-support app for the same bakery chain. Both should draft text with Claude through the chain's Google Cloud project.

Claude Models on Google Cloud (Anthropic managed), the Claude API operated by Anthropic and reached with Google credentials, has beta clients for both languages. Each install pairs the Anthropic SDK with a second package. In PHP, `anthropic-ai/sdk` goes with `google/auth`:

```bash
composer require anthropic-ai/sdk google/auth
```

```php
use Anthropic\GoogleCloud\Client;

$client = new Client();
```

In Ruby, the `anthropic` gem goes with `googleauth`:

```bash
gem install anthropic googleauth
```

```ruby
client = Anthropic::GoogleCloudClient.new
```

The agency should use the latest release of each SDK. Both clients read the workspace ID from `ANTHROPIC_GOOGLE_CLOUD_WORKSPACE_ID`, or from a constructor value named `workspaceId` in PHP and `workspace_id` in Ruby.